Event Viewer is the Windows record that separates a crash from a hang when an admin investigates an Office problem in a Claude for M365 session. Inside Event Viewer, select Windows Logs and then Application. The events of interest come from `EXCEL.EXE`, `POWERPNT.EXE`, `WINWORD.EXE`, or `OUTLOOK.EXE`, and they should fall near the time of the problem that the user reported. This record exists on Windows only.